A recipe app uses the Claude API to suggest ingredient substitutions. Its answers score well on the team's eval, a fixed set of scored test cases, but users wait too long for each reply and the monthly bill keeps growing. The lead developer assumes that score-improvement workflows are only for apps with poor answers.

The `/claude-api hillclimb` workflow covers her case too. Hill-climbing means improving an app round by round against a fixed eval, and the number being moved is usually the quality score going up. Just as often, though, it is cost or latency going down while quality holds.

She runs the same loop with a different target: run the eval, change something in the codebase, and run it again, watching whether response time or spend drops. The quality score acts as the constraint, because the goal is a cheaper or faster app whose substitutions stay as good as before.